**Is it fine to leave the CA private key on my laptop after loading it into Kubernetes for the MCP tunnel? Figured I might need it again.**

Don't leave it there. With the "Your own CA" option on a Claude Enterprise MCP tunnel, once you've created the `tunnel-ca` Secret that hands the certificate authority (CA) to the setup component, the next step is securing the key. What you do depends on where the CA came from. If you just generated it, move `ca.key` out of the directory where you created it and into your secrets manager. If you reused a CA that already existed, for instance one shared across clusters, delete the working copy of `ca.key` that you used for this install.